**Questions and answers: where data-consolidate gets facts it could have guessed**

The data-consolidate skill belongs to the Claude for Manufacturing plugin and joins plant data into one dataset. Several of its rules name where a fact must come from.

*One part has quantities in each and in `box12`. What is the total?*
The skill tells Claude to refuse a single total for that key, report each quantity in its own unit and compute no conversion. What a `box12` holds is a fact from the plant, not an inference. The conflict is an integrity flag on the row and is named in the report. Inches versus millimetres is handled alike.

*Can a large time value be assumed to be minutes?*
No. On routings and actuals the unit, minutes or hours, is read from the header or a unit column. If it is undeclared, or a routing says minutes while the actuals for that operation say hours, both rows are flagged and no conversion enters the dataset. The backflush check, which compares booked hours with the routing standard, may convert for its own comparison and prints that it did.

*Which cell does a work center belong to?*
The `Machine classes` table in the Plant context answers, through its `Work centers` and `Cell` columns. An unlisted work center is named and left with a null cell.

*Is `4471B` the same part as `PN-4471-B`?*
It falls under rung 3 of the key normalization ladder only where dropping the prefix leaves exactly one matching part on the `parts` tab, and the prefix used is stated.

*What time zone is a record in?*
The dataset contract requires a zoned `as_of` timestamp on every row. NetSuite's zone comes from the account's company preference, or else its `## Plant context` source-clock row. Infor M3's comes from the server clock (`ARS200MI_ServerTimeZone`) or the M3 source-clock row.